**Q: Before I ask our admin for a key: what scopes exist for Claude Enterprise user management, and how do I pick?**

Ask for an Enterprise Admin API key, and choose scopes by resource and HTTP method:

| Request | Scope |
| --- | --- |
| Member and invite `GET` | `read:members` |
| Member and invite `POST`, `DELETE` | `write:members` |
| Group `GET` | `read:rbac_groups` |
| Group `POST`, `DELETE` | `write:rbac_groups` |

The read-only custom-role endpoints accept `read:members`. If your tool never writes, there is a shortcut: a key with the read-only `read:org_audit` scope can call every user management `GET` endpoint, covering members, invites, groups, group members and custom roles.

One action needs two scopes. Assigning the `managed` role, whose permissions come from custom roles attached to the member's groups, requires `write:rbac_groups` in addition to `write:members`.